**Q: We host an MCP server at a public HTTPS address and other clients already reach it fine. Before I apply for tunnel access, do I need a tunnel at all?**

Skip the application. When a Model Context Protocol (MCP) server is already reachable from the internet, connect Claude to it directly. There are three ways, depending on where you work:

- the Messages API MCP connector
- the Claude Managed Agents MCP connector
- a custom connector in claude.ai

An MCP tunnel, which gives Claude a path into a private network, is for other cases: a server that can't have a public endpoint, or a network that can't allow inbound traffic from Anthropic's IP addresses. Tunnels are available in Claude Enterprise and in research preview on Claude Platform.